**Which workspace identifier goes in the AWS key policy**

Halfway through editing an AWS KMS key policy, the developer of an event-ticketing chatbot wants to list the two Claude workspaces that the key is meant for. He has copied values starting with `wrkspc_` and is about to paste them in.

Those are the wrong values. For customer-managed encryption keys (CMEK), where his key wraps the data keys that encrypt stored data at Anthropic, an AWS KMS key policy can name workspaces by their compartment IDs. A compartment ID is the UUID that Anthropic gives each workspace for encryption. It is a separate value from the workspace ID, which starts with `wrkspc_`.

He needs the compartment ID for each of the two workspaces. The format gives a quick check before saving: if a value in the policy begins with `wrkspc_`, it is a workspace ID rather than a compartment ID.